agri-mcp.tcit.cl, the Claude marketplace connector for the AGRI farm-management platform, includes these among its listed delete tools:

```
agri_delete_application_orders
agri_delete_goods_issues
agri_delete_goods_receipts
agri_delete_harvest_tags
```

They delete application orders, goods issues, goods receipts and harvest tags in AGRI. The connector marks its delete tools as destructive so that Claude asks before making irreversible changes.